Kofi, an architect, uses one Google account for his firm and another for personal mail. He connected the firm account to Claude, yet his browser is signed in to the personal one, and he wants to view a project Google Doc beside the chat. Claude's live-editing pane for Google Docs, Sheets, and Slides needs a Google session to show a file, and where that session comes from depends on the platform. Claude on the web uses the Google account already signed in to the browser, which in Kofi's case is the personal one. Claude Desktop asks him to sign in to Google within the pane. When the account in the pane differs from the account he connected to Claude, Claude tells him so and offers to switch.